The Claude for Legal dashboard template in Anthropic's claude-for-legal repository sets three coding rules for untrusted input, meaning values that came from outside the session:

- The inline JS sorter/filter sets cell text via `textContent`, never `innerHTML`.
- No `<script>` block is emitted whose contents interpolate untrusted strings.
- An untrusted URL is not rendered into `href` or `src` without a scheme check, and only `http:`, `https:` and `mailto:` are allowed.